**Why credentials have one more operation than vaults**

Six actions apply both to vaults and to the secrets inside them in Claude Managed Agents (beta): create, list, get, update, delete and archive. For a credential, meaning one secret in a vault, these are named CreateCredential, ListCredentials, GetCredential, UpdateCredential, DeleteCredential and ArchiveCredential. Credentials gain a seventh action that vaults lack, the validation of an MCP OAuth credential. That extra operation is McpOauthValidate, which brings the credential total to seven against six for vaults.